**`symlink resolution changed after permission was checked`**

Claude Code uses two forms of this refusal. `its symlink resolution changed after permission was checked` means a symlink along the path, or at a Grep or Glob search root, was replaced between the permission check and the operation. `its parent-directory symlink resolution changed after permission was checked` means a directory the write path passes through no longer resolves to the approved location. For repeats on one path, identify what keeps rewriting the link, such as a build tool or file watcher, or ask Claude to use the resolved path.